In the tool catalog of a brewery-management software company, every Anthropic product gets a checkbox labeled "prompts not stored." The developer who maintains it ticked the box for Claude Code and is about to tick it for Claude for Excel, which the operations staff want for their batch-yield workbooks.

The second box stays empty. The label describes zero data retention (ZDR), which prevents prompts and responses from being stored at rest after the API response is returned, except where needed to comply with law or combat misuse. Claude for Excel is not currently ZDR-eligible.

Claude Code is eligible under two offerings, and its tick is conditional. Use with pay-as-you-go API keys from a Commercial organization is covered when that organization has a Legacy ZDR arrangement for the Claude API. Use through Claude Enterprise is covered when Anthropic has enabled ZDR for Claude Code on Claude Enterprise for the organization.